**I changed the model to Claude Haiku 5.5 and my request with a thinking budget now gets a 400 error. What's the fix?**

Claude Haiku 5.5 rejects `thinking: {"type": "enabled", "budget_tokens": N}` with a 400 error. That token-budget form worked on Claude Haiku 4.5. Switch the Messages API request to adaptive thinking:

```json
{
  "model": "claude-haiku-5-5",
  "max_tokens": 16000,
  "thinking": { "type": "adaptive" },
  "messages": [{ "role": "user", "content": "..." }]
}
```

Check your response parsing in the same pass. A response is made of content blocks, and code that treats the first block as the answer needs updating. Pick the blocks you want by their `type` field instead of by position.